**Decision guide: when may an NDA go to signature under nda-review?**

The nda-review skill in Anthropic's commercial-legal plugin (claude-for-legal repository) classifies inbound NDAs as GREEN, YELLOW or RED. GREEN is the only path to signature without lawyer review, so the skill places several tests in front of it.

**1. Does the practice profile have an attorney-reviewed `## NDA triage positions` section?**
If it does not, GREEN is unavailable, because the skill forbids issuing it against default or absent positions. Its stated reason is: "Issuing GREEN against defaults means a non-lawyer set the positions the next non-lawyer relies on." Claude is told not to route to signature and to treat YELLOW as the right call, since YELLOW puts the NDA in front of a human who can decide. The user is given two ways forward: route this NDA for attorney review, or set the positions with their commercial counsel by running:

```
/commercial-legal:cold-start-interview --full
```

**2. Does the NDA meet every playbook position, with no term triggering a RED flag?**
The playbook is the team's set of positions in `~/.claude/plugins/config/claude-for-legal/commercial-legal/CLAUDE.md`. Each check has to be confirmed against that file before GREEN is called. GREEN requires both full compliance and the absence of any RED flag under the playbook.

**3. Is the user a non-lawyer?**
Before moving past GREEN to signature, the skill has Claude read `## Who's using this` in the same config file. If the Role is Non-lawyer, Claude is to warn that countersigning an NDA binds the company and ask whether the user has reviewed it with an attorney. The skill does not allow proceeding past this gate without an explicit yes.